For an annual review, Devon, an analyst at a retail chain, wants Claude costs going back as far as possible and has typed a bare date from 2025 into his existing reporting job.

That job calls the Claude API's legacy Get Cost Over Time endpoint, `GET /v1/organizations/analytics/cost_report` (Claude Enterprise plan, API key with the `read:analytics` scope). Its required `starting_at` parameter marks the inclusive start of the range, and Devon's value breaks two rules. It must be a timezone-aware RFC 3339 timestamp, not a bare date, and it can be no earlier than 2026-01-01T00:00:00Z. A third limit moves with the calendar: on the first page, `starting_at` must fall on a UTC day no more than 456 days before the current UTC day.

```
GET /v1/organizations/analytics/cost_report?starting_at=2026-03-01T00:00:00Z
```

New integrations should use `GET /v1/organizations/analytics/cost`.